**I'm writing a runbook for our upload screening on claude.ai and my draft starts with "Anthropic calls our server." Did I skip anything?**

You skipped three steps. File checks (beta, Claude Enterprise) handle a covered upload like this:

1. The member attaches a file.
2. Anthropic checks the size limit; an oversized file is refused by default, with no request sent.
3. Anthropic reads the sensitivity labels.
4. A request called a file frame goes to your AI security server, and the upload waits.
5. Your server returns a verdict.
6. The file proceeds on `allow` or is refused on `deny`.

Note the preconditions in your runbook: **Check files** and **Enforce verdicts** are both on, shadow mode isn't active, and the upload falls inside the rollout percentage.